# Glossary: Terms in Anthropic's Multimodel Measurements on Claude Platform

**Part.** One of 201 slices of the code corpus in Anthropic's internal defect-search benchmark, which ran on Claude Managed Agents. The whole corpus is larger than one context window.

**Solo configuration.** One model runs one session per part, and each session is given the findings so far.

**Orchestrated configuration.** Claude Fable 5.2, Claude Fable 5.1 or Claude Opus 5.5 runs at `high` effort as the orchestrator, through multiagent orchestration of the `multiagent_20261001` type. It calls one predefined agent, the subagent, once per part and up to 25 at a time. The subagent runs at its model's default effort, and inline agents and dynamic workflows are turned off.

**Assembly session.** The last session of either configuration. It uses no subagents and gathers the findings.

**Isolated machine.** The virtual machine where every defect-search agent used the benchmark's own shell and file tools. Before any agent started, installed copies of the corpus's packages were removed, and the evaluation checked that no connection from the machine succeeded.

**Cost per run.** The platform's list cost of a run's sessions: tokens with prompt caching plus session runtime. An extra check on tool calls, part of the evaluation's safety setup, is not counted. Five Claude Opus 5.5 runs at `high` are priced from token counts alone at 5-minute cache prices, because each ran partly with the 1-hour cache duration, which has costlier cache writes.

**Client-side advisor loop.** The substitute for the advisor tool in Anthropic's DeepSWE pairings of August 7, 2026, with identical accounting. An executor model does the task and consults a second model, the advisor. On Datacurve's 113 long-horizon engineering tasks (five languages, program-based verifiers), a low-effort Claude Sonnet 5 executor scored 23 points higher with an advisor than alone.